Traffic from a ticket-routing help desk passes through a company gateway that wants its own token, while the Claude API behind it needs an API key. Handing the client both used to work, but the Python SDK v2 raises `ValueError` for two credentials and the TypeScript SDK v1 throws a `TypeError`.

The way through is to make the gateway token the client's one credential and add the key as a default header. In Python SDK v2:

```python
client = Anthropic(auth_token=token, default_headers={"X-Api-Key": key})
```

In TypeScript SDK v1:

```typescript
const client = new Anthropic({
  authToken,
  defaultHeaders: { "X-Api-Key": apiKey }
});
```

The token travels in `Authorization` and the key in `X-Api-Key`, a header the Claude API still accepts. The gateway should remove its `Authorization` header before forwarding, because the Claude API expects one credential for each request.